**Q: We run a couple of different key types against the Compliance API, and our parent org uses Centralized Management. Which admin page re-enables which key?**

The page depends on the key:

- **Compliance Access Key** (`sk-ant-api01-...`): use the API settings page in claude.ai, at `claude.ai/admin-settings/api-access`. In the menu it is **API** under **Organization settings**.
- **Console Admin API key** (`sk-ant-admin01-...`): use the Admin keys page in the Claude Console, at `platform.claude.com/keys/admin-keys`.
- **A key that works across all organizations**, when the parent organization is enrolled in Centralized Management: a parent organization owner re-enables it on the API keys page of admin.claude.com, at `admin.claude.com/api-keys`.

All three routes apply only to disabled keys. A deleted key cannot be restored and has to be replaced with a new one.